**Self-test: Claude usage and cost reporting, with answers**

**1. An administrator of a Claude Enterprise (claude.ai) parent organization searches the Claude Console for an Admin API key and finds neither the key nor the organization. What explains this?**
Claude Enterprise parent organizations don't appear in the Console and have no Admin API keys. For them, an Analytics API key is the only way to reach usage and cost data.

**2. Which API does that administrator call, given that the legacy Usage and Cost API is closed to Enterprise organizations?**
The Usage and Cost Analytics API, which is in beta, authenticated with the Analytics API key.

**3. What conditions let a single key report on all of a parent's child organizations at once?**
Centralized Management must be in use. The key needs the `read:analytics` scope and must be created at the parent organization level. The combined usage and cost report comes through the Usage and Cost Analytics API.

**4. Match each need to an observability partner with a ready-to-use Claude API integration.**
- Attributing usage and cost to Jira work items: Tempo.
- Advanced querying and visualization through OpenTelemetry: Honeycomb.
- An agentless integration with out-of-the-box dashboards and alerts: Grafana Cloud.
- LLM Observability with automatic tracing and monitoring: Datadog.
- Tracking and forecasting costs on a cloud intelligence platform: CloudZero.
- FinOps for cloud and AI cost management: Harness.
- FinOps for LLM cost and usage observability: Vantage.

**5. What do those partner integrations save a team from doing?**
Writing custom code. They supply dashboards, alerting and analytics for monitoring Claude API usage and cost.